"Status report writer," "Financial model builder" and "RNA sequencing pipeline" are Anthropic's three examples of how complex an Agent Skill (a folder of instructions, scripts and resources for an agent) can be. The simple "Status report writer" runs about 100 lines and covers templates and formatting. The intermediate "Financial model builder" runs about 800 lines and handles data retrieval and Excel modeling with Python. The complex "RNA sequencing pipeline" has 2,500+ lines and coordinates HISAT2, StringTie and DESeq2 analysis.